**We have Legacy ZDR. Does accepting the platform terms change anything right away?**

*Our organization has Legacy ZDR with Anthropic. I'd like to sign the terms now and sort out workspaces later.*

Reverse that order. For a company with Legacy ZDR, accepting the Platform Zero Data Retention terms in Anthropic's Verification Portal is itself the action that turns on access with zero data retention (ZDR) to the Claude models those terms cover. The reach is wide: every workspace that doesn't have 30-day retention, in the organizations that serve your end customers (your own customers). Since only eligible business customers may be offered ZDR on those models, review how to separate eligible traffic before your admin accepts.